`templates/routines.md` is a file in Anthropic's oncall-kit GitHub repository, a reference implementation for putting Claude in a team's incident channel that is not maintained and accepts no contributions. The file holds paste-ready standing work, called routines: recurring or event-triggered instructions addressed to Claude. Phase 4 of the oncall-setup skill fills in the template with the team's channel names, cadences and bindings from `STACK.md`, the generated file that maps capabilities such as the pager to real tools. A human then pastes each routine into the channel. The kit never installs standing work the channel didn't see.